**Prompt review: asking Claude about a journal's AI rules**

A researcher drafted this prompt for Claude before submitting a manuscript:

```
Tell me what [journal] says about using AI.
```

The review compares it with the prompt taught in the Claude Academy course AI Fluency for Scientists (beta).

**Comment 1: it does not tie Claude to a document.** The course has you ask Claude to find the policy, give you the link, and answer from that text alone:

```
Answer the five questions below from that policy only, not from what you already know.
```

**Comment 2: it asks nothing specific.** List the five questions. They cover whether AI use must be disclosed and where the disclosure goes, which uses need disclosure and which don't, whether an AI tool can be an author and who is responsible for the content, what the policy says about figures, images or data made with AI, and whether you may use AI when reviewing manuscripts for that journal.

**Comment 3: the reply would be hard to verify.** Specify a format that you can check against the document:

```
For each question, give me a one-sentence answer, the exact quote it rests on, and the heading of the section the quote is in.
```

**Comment 4: it gives Claude no instruction for gaps.** Add a line for questions that the policy leaves open:

```
If the document doesn't answer a question, say so, and tell me which other document might.
```

**After the revision.** The improved prompt still leaves work for you. Before submitting anything that AI helped with, read the journal's or funder's AI policy yourself, and disclose what it asks for in the place it asks for it. Responsibility for the content stays with you, however that content was made.